The managing partner of an accounting practice has several staff members, each assigned to different clients. She wants everyone to reach client books through Claude, with each person seeing only their own clients, and she wants a record of what was done.

NumbersGame MCP, a Claude marketplace listing for QuickBooks Online and Xero, says that it is built for bookkeepers and accounting firms, and three of its features match her needs. A firm can connect several client companies under one login. It can invite team members with per-user access to only the companies they work on. It can also keep every tool call logged, a tool call being one use of an operation such as `create_invoice`. The partner would connect the client companies, invite each staff member, and grant access to that person's assigned companies only.